**Claude Sonnet 5.5 has the 300k output beta. Does Claude Sonnet 5.6 inherit it?**

*Newer model, so surely every limit is at least as high as on Sonnet 5.5?*

That assumption fails here. The beta header `output-300k-2026-03-24` allows up to 300k output tokens on the Message Batches API, and Claude Sonnet 5.6 is not among the models listed for it. The listed models are:

- Claude Opus 5.5, Opus 5, Opus 4.8, Opus 4.7 and Opus 4.6
- Claude Sonnet 5.5, Sonnet 5 and Sonnet 4.6
- Claude Haiku 5.5

For Claude Sonnet 5.6, plan around 128K output tokens, which is the limit on the synchronous Messages API. A batch job that depends on longer outputs needs one of the models above, with the beta header set.